LEARNINGS.md in Anthropic's archived riv2025-long-horizon-coding-agent-demo repository found inconsistent model defaults across four places in the code. The `Makefile` `DEFAULT_MODEL` and the fallback in `bedrock_entrypoint.py` both used `us.anthropic.claude-opus-4-6-v1`. The constant in `src/config.py` was a `claude-sonnet-4-5` ID, which meant a different model (Sonnet rather than Opus) and a different ID format ending in a `:0` version suffix. The fourth reference, in `docker-compose.yml`, was a `claude-opus-4-5` ID.